**In-app Google sign-in: what Claude Code sends to Google**

In-app Google sign-in, used by Claude Code in the terminal under an Enterprise Admin Console connection, adds an exchange with Google to the exchanges that the terminal already has with Anthropic. Claude Code sends the authorization code and the tokens of that Google sign-in to `oauth2.googleapis.com`. The organization's **Google OAuth client secret** goes to the same Google host.